Four Mythos models (`claude-mythos-5-2`, `claude-mythos-5-1`, `claude-mythos-5`, `claude-mythos-preview`), three Fable models (`claude-fable-5-2`, `claude-fable-5-1`, `claude-fable-5`) and two Haiku models (`claude-haiku-5-5`, `claude-haiku-4-5-20251001`) can be used when a Claude Messages API conversation should be summarized automatically as its input reaches a set token count. That capability, in beta, is threshold compaction.